Finding where a function is called may take only a direct grep call, yet an agent running on Claude Opus 4.6 might hand the lookup to delegated helper agents, which is the slower route in that case. The cause is that model's strong inclination to delegate, even when doing the work itself would suffice. Anthropic describes this as overuse of subagents. Developers who observe it should add explicit guidance to the prompt that separates the cases where subagents are justified from the cases where Claude should act directly.